The outreach-composer skill in Anthropic's Small Business plugin has universal rules for subject lines and length. Subject lines should vary, each reflecting the angle of its own message, because four messages with the same subject stack into one thread that reads as nagging. On length, each message in a sequence has a maximum word count called a ceiling, and the skill states: "Ceilings are ceilings, not targets." It says a 40-word message that says the thing outperforms a 118-word one that circles it.